**The cheapest perfect score in the claims-adjudication sweep**

A 10/10 score in both trials for about $500 per 10k tasks was the best trade of cost and quality in the model-and-effort sweep of the Claude Cookbook's "Cost Optimization on the Claude API" notebook (August 9, 2026). On the same claims-adjudication eval, the uncached Opus baseline at high effort also scored 10/10 but cost $2,906. Sonnet at low effort dropped to 9/10 and 8/10, and Haiku, at roughly $200, scored 7/10 and 4/10. The Pareto-optimal winner was the notebook's Sonnet model at medium effort with prompt caching, labeled "sonnet · medium · cached."